On the `gcp_base_url` path, where the Claude Office add-in reaches Google Cloud Vertex AI through an organization's gateway, the add-in sends the headers it would send to Vertex AI itself: `authorization`, `content-type`, `accept` and `user-agent`. The first one carries the user's Google access token as `Authorization: Bearer`. That credential is the user's own Google OAuth token with the `cloud-platform` scope. The gateway should pass it along to Vertex AI and should not store it.